**Q: My install cell dumps a wall of pip text into the notebook. How do the Claude Cookbooks want that handled?**

Put `%%capture` at the top of the cell. The cookbook-audit style guide in anthropics/claude-cookbooks says to use it when installing with pip, so that the install output, which can be very noisy, is not printed to the Jupyter stdout. Its good example also installs all packages in a single line:

```python
%%capture
%pip install -U anthropic scikit-learn voyageai
```

The guide's bad example has no `%%capture` and gives every package its own line, starting like this and running on for six installs:

```python
%pip install anthropic
%pip install foo
%pip install bar
```